**Fifty homemade test prompts and a bigger question**

For a home-repair app that walks people through rewiring lamps and fixing gas grills, the lead developer wrote fifty tricky prompts and ran them against Claude Fable 5. His cofounder reads the results and asks something that the list can't settle: what did Anthropic itself evaluate, and what did it decide about releasing the model?

That review starts with the system card, the document that holds safety evaluations and deployment decisions for Claude Fable 5 and Claude Mythos 5. It is available at https://www.anthropic.com/claude-fable-5-mythos-5-system-card.

The same card serves a reviewer interested in either model. Since it covers both, the cofounder checks which model each passage concerns. The app uses Claude Fable 5, whereas Claude Mythos 5 is limited to organizations verified through Anthropic's verification programs, such as the Cyber Verification Program.